**Is an `<a href>` fine for "Add Claude as a login"?**

*The user has a live session in my product and wants Claude as a second way in. I planned to drop in a simple anchor tag.*

Use a form for that case. When someone is already logged in to your product and is adding Claude as a login method, the Sign in with Claude flow should start from a form, not a link.

This changes the first step, in which your back end creates new `state`, `nonce`, and PKCE code verifier values and redirects the browser to `https://auth.claude.com/oauth/authorize`. Replace the anchor with a form that starts the flow. Sign in with Claude is a Beta Service, and its behavior can change during the beta.